# Worked Example: An Existing v1 Project Under the mcp-builder Skill

A developer asks Claude to add a tool to an MCP (Model Context Protocol) server written in TypeScript. The project's `package.json` already depends on `@modelcontextprotocol/sdk`, which means it uses v1 of the MCP TypeScript SDK. Anthropic's mcp-builder skill gives Claude specific instructions for this case.

**First, one short notice.** The skill tells Claude to inform the user once, in a sentence or two, of three things. A notice that meets the instruction could read:

> v2 (`@modelcontextprotocol/server`) is the current stable release, and v1 receives only bug and security fixes. Running `npx @modelcontextprotocol/codemod@latest v1-to-v2 .` migrates the project.

**Second, continue on v1.** Unless the developer asks to migrate, Claude is to carry on with v1. The notice is not repeated, and Claude does not migrate the project on its own initiative.

**Third, keep to one version.** The skill says not to mix v1 and v2 in one project, so the new tool is written for v1 like the rest of the server.

**If the developer asks to migrate.** This command moves the project from v1 to v2:

```
npx @modelcontextprotocol/codemod@latest v1-to-v2 .
```

From then on the rule against mixing points the other way. Code samples written for v1, meaning those with imports from `@modelcontextprotocol/sdk/...`, don't apply to v2 and should not be used as patterns for the migrated server.